The vendor-check skill in Anthropic's Legal Productivity Plugin reports seven fields for each vendor agreement found. Agreement type covers NDA (non-disclosure agreement), MSA (master services agreement), SOW (statement of work), DPA (data processing agreement), SLA (service level agreement), License Agreement and others. Status is Active, Expired, In Negotiation or Pending Signature. The remaining fields are effective date, expiration date, auto-renewal (yes or no, with renewal term and notice period), key terms (liability cap, governing law, termination provisions), and amendments or addenda on file.